Whether a Claude API request read from the prompt cache or created a cache entry can be checked from its token counts. The standard caching run printed in the Claude Cookbook's speculative prompt caching notebook (May 15, 2025) showed 22 input tokens, 362 output tokens, 0 cache read tokens and 151629 cache creation tokens. With the Anthropic Python SDK, these numbers come from `input_tokens`, `output_tokens`, `cache_read_input_tokens` and `cache_creation_input_tokens` on `response.usage`.

```python
usage = response.usage
print(usage.input_tokens, usage.output_tokens)
print(usage.cache_read_input_tokens, usage.cache_creation_input_tokens)
```